On her first morning with Anthropic's sales plugin, Alice Guzman, an account manager at a medical supplies wholesaler, tried to link her Salesforce account and her Outlook mailbox and could not sign in to either.

Both connectors are included in the plugin, but neither can be used until the organization sets it up. For Salesforce and for Microsoft 365, an admin enables the connector in Claude first, and only then can people sign in. The Salesforce setup also involves the organization's Salesforce app, which has to be set up as part of it. Microsoft 365 is the connector behind Outlook, Teams and SharePoint.

Alice's next step is to ask her admin to do this. Once the connectors are connected, the skills use them the same way as any other tool in their category. Until then, she can upload an export or paste notes.